**Refusing a navigation and telling Claude why**

A blocked navigation has two results: the driver's `navigate` method is skipped, and Claude receives the message you wrote. An allowed one needs no return value from your check. The signal for blocking, in a URL policy for the beta SDK browser toolset, is a thrown `ToolError`. Below, `isAllowed` stands for your own boolean test.

```typescript
import { type BetaURLContext, ToolError } from "@anthropic-ai/sdk/helpers/beta/toolsets";

function urlPolicy(ctx: BetaURLContext, url: string): void {
  if (!isAllowed(url)) {
    throw new ToolError(`blocked: ${url} is not on an allowed host`);
  }
}
```

The Python SDK works alike: raise `ToolError` from `anthropic.tools`, and take `BetaURLContext` from `anthropic.tools.browser`.